**What syntax do path patterns use in a Claude Tag domain entry, and can I match on query parameters?**

They are RE2 regular expressions, and query parameters are out of reach. In the Claude Tag API (beta, Claude Enterprise organizations only), a Bundle's domain entry allows or blocks the requests that its `match` object selects. Every item in `match.path_patterns` gets tested against the path of the request after decoding, with the query string left off. For a request to `/docs/guide?version=2`, the pattern sees only `/docs/guide`, so nothing you write can select on `version=2`. Write your patterns for the decoded form of the path, and stick to RE2 syntax.